**jdtls-lsp**

jdtls-lsp is a plugin for Claude Code that supplies a Java language server. The server it uses is Eclipse JDT.LS, and through it the plugin provides code intelligence and refactoring for Java code. The plugin lives in the `plugins` folder of Anthropic's `claude-plugins-official` repository on GitHub, at `plugins/jdtls-lsp`. That folder holds the internal plugins that Anthropic develops and maintains.